**How to tell that the speed change took effect**

Product manager Hugo sent `@Claude !fast` in a Slack thread shared with three designers. He planned to post a note telling them that Claude would now answer more quickly and might be on a different model.

Claude Tag, which is Claude working in Slack, makes that note unnecessary. It confirms the `!fast` command with a reply that everyone in the conversation can see. The command turns on fast mode, which gives faster output at a higher cost per token and runs on Opus models. When Claude switches the model, the confirmation also names the new one, as in this example:

```text
Fast mode is on for this thread. Switched to claude-opus-5-5, since the previous model has no fast mode.
```

Had Hugo sent the command at a channel's top level, the reply would say "channel" in place of "thread".